**Was Claude Sonnet 5.5 exclusive to the Claude API at release?**

*New to this. My manager guessed the cloud providers get Claude models later, and our account is on Microsoft Foundry.*

For this model, the launch covered the cloud platforms as well. Claude Sonnet 5.5 launched on September 28, 2026, and was available on five platforms: the Claude API, Claude in Amazon Bedrock, Claude Platform on AWS, Claude Models on Google Cloud (Google managed), and Claude in Microsoft Foundry. Your platform is on that list. Note that AWS appears twice, as Amazon Bedrock and as Claude Platform on AWS. The model ID announced at launch was `claude-sonnet-5-5`. Code written for Claude Sonnet 5 can break on Claude Sonnet 5.5, so review it before switching.